**Decision guide: Messages API or Claude Managed Agents for a private MCP server**

Suppose a Model Context Protocol (MCP) server runs inside your network, and an MCP tunnel on Claude Platform already connects it to your workspace. On the Claude API, two APIs can use that tunnel: the Messages API and Claude Managed Agents. This guide shows which factors separate them and which do not.

*Factors that do not decide the choice*

- **Maturity.** Both APIs support MCP tunnels at research preview status, so neither is the more stable route. The preview is offered "as-is", with no uptime, support or continuity commitment, and Anthropic may modify or discontinue it at any time.
- **Model.** Each API covers all models. Switching models does not change the status, because tunnels are in research preview on every model.

*Factors that do*

| Question | Messages API | Managed Agents |
| --- | --- | --- |
| Where is the server attached? | In the request's `mcp_servers` array, through the MCP connector | In the Claude Console, in the agent's MCP server list |
| How is the address given? | A `url` whose host is `<subdomain>.<your-tunnel-domain>` | Select the tunnel, then fill in **Subdomain** and **Path** |
| Which beta header is listed as required for tunnels? | One of three `mcp-client-*` values | None is listed |

Choose the Messages API when your own code builds each request. That code must send one of `mcp-client-2026-11-21`, `mcp-client-2026-09-15` or `mcp-client-2025-11-20`. Any one of the three meets the requirement.

Choose Managed Agents when you want to attach the server to an agent in the Console. The three `mcp-client-*` headers are specified for the Messages API only.

Neither route reaches claude.ai. Tunnels created through the Console are not available there as connectors, and claude.ai needs a separate MCP tunnel in Claude Enterprise.